Developers at a fintech startup tell Marta, their infrastructure lead, that sessions never get going after she edited the script that checks out repositories. Her failure graph shows a flat zero.

She is watching the wrong series. Her company runs Claude Code self-hosted environments, a public beta for Team and Enterprise plans, in which a runner starts each cloud session as a child process on her hosts. The counter `claude_code_self_hosted_runner_sessions_failed_total` moves only when that child exits on its own with a non-zero code, which means a crash or a setup failure after spawn.

A broken checkout hook strikes earlier, before any child exists. Failures at that stage, including git preparation problems and token issues, appear only in `session_init_errors_total`. Marta should graph both series: `session_init_errors_total` for trouble before spawn, and `sessions_failed_total` for children that started and then exited with an error code.